`"type": "mcp_toolset"` marks an object in the `tools` array as an MCPToolset, one of the two components of the MCP connector, a beta feature of the Claude Messages API for reaching remote Model Context Protocol (MCP) servers. The toolset handles tool selection and tool settings, while the URL and any authorization token stay in the `mcp_servers` array. Its required string `mcp_server_name` links the two. In the Python SDK:

```python
client = anthropic.Anthropic()

response = client.beta.messages.create(
    model="claude-opus-5-6",
    max_tokens=1000,
    messages=[{"role": "user", "content": "What tools do you have available?"}],
    mcp_servers=[
        {
            "type": "url",
            "url": "https://example-server.modelcontextprotocol.io/sse",
            "name": "example-mcp",
            "authorization_token": "YOUR_TOKEN",
        }
    ],
    tools=[{"type": "mcp_toolset", "mcp_server_name": "example-mcp"}],
    betas=["mcp-client-2025-11-20"],
)
```